Jonas types "add login to the app" and then steps away for lunch. The request leaves a lot open: passwords or magic links, sessions or tokens, which pages need protection. He worries that any question Claude raises will vanish before he returns.

Claude Code has a built-in tool for this moment, `AskUserQuestion`. With it, Claude asks multiple-choice questions to gather requirements or clear up ambiguity, so Jonas can pick among concrete options rather than write out a long explanation. By default, those questions stay open until he answers them. When he comes back to his desk, the choices are still waiting, and he can select magic links and the pages to protect. The exact tool name, `AskUserQuestion`, is what he would use in a permission rule, subagent tool list or hook matcher.